A proposed edit from Claude that is only partly right can be adjusted in the diff before it is applied in the Claude Code extension for VS Code. Rewriting is done by typing straight into the diff. Picking individual changes is done with **Accept this change** and **Reject this change**, provided the diff has no more than 100 changes. Users with **New Look** enabled see these buttons on a single change initially, and the buttons advance after each decision. Don't save or close the diff before answering **Yes** or **No** in the chat panel.